**One agent definition, separate credentials per session**

A team is building a release-notes agent on Claude Managed Agents, and it needs tools from a remote issue-tracker server. Their first sketch hard-codes the tracker token next to the server address in the agent definition, which several engineers edit.

The MCP connector, which reaches remote Model Context Protocol (MCP) servers, handles this differently in Managed Agents. The team declares the MCP server on the agent. Each session then supplies credentials by referencing a vault, so the secret never has to appear in the agent definition.

This differs from the Messages API, where every request passes `mcp_servers` and a matching `mcp_toolset`, and the developer supplies OAuth tokens through `authorization_token`. MCP support in Managed Agents is in beta for all models on the Claude API, Claude Platform on AWS and Claude Models on Google Cloud (Anthropic managed).